Having Claude Enterprise does not by itself give Claude Code zero data retention (ZDR). Coverage begins when Anthropic turns on a dedicated offering for that particular organization. A Legacy ZDR arrangement for the Claude API is a different offering, and it concerns Claude Code run with pay-as-you-go API keys from a Commercial organization. The one that an Enterprise organization has to request is ZDR for Claude Code on Claude Enterprise, and enabled metrics logging still exempts productivity data from it.